Some steps in moving Messages API code from Claude Sonnet 5.5 or Claude Haiku 5.5 to Claude Sonnet 5.6 alter the system prompt or tools, and those alterations belong in fresh conversations. If a conversation in progress was already edited or must be, either complete it on the model it is using or have its failing thinking blocks dropped. The reason is that blocks produced by these two models fall under Claude Sonnet 5.6's test for unchanged preceding content, the prefix check.